A custom `spawnClaudeCodeProcess` must end every line of output with a newline, as of version 0.3.347 of the Claude Agent SDK for TypeScript. That release changed the SDK to ignore a last line of Claude Code's output that has no newline, so an implementation that omits the final one has its last line dropped.